`/validate` is the slash command in the Data plugin for Claude that runs quality assurance (QA) on an analysis before it is shared. The plugin's marketplace listing describes this kind of check as pre-delivery validation. It is meant to catch issues such as survivorship bias or incorrect aggregation before the results go to stakeholders.